To prove which OAuth app is calling, a back end using Claude Platform OAuth (beta) can send a short-lived JWT signed by its identity provider, the signing service in your own infrastructure. The app itself does not issue or sign this JWT. It accompanies requests to three endpoints on `auth.claude.com`: pushed authorization request (PAR), token, and revocation. The JWT is called a client assertion, and the standard behind it is RFC 7523, JWT client authentication.